**Will my function-calling loop see Claude's tool requests?**

*I heard that the OpenAI-style endpoint for Claude only hands back plain text, so agents built on tools won't work. True?*

That's not accurate. Responses from Anthropic's OpenAI SDK compatibility layer for the Claude API fully support three fields on `choices[].message`: `role`, `content` and `tool_calls`. In Python, with `response` coming from `client.chat.completions.create(...)`, you read them like this:

```python
message = response.choices[0].message
print(message.role)
print(message.content)
print(message.tool_calls)
```

One limit sits on the request side: `strict` in a tool's function definition is ignored. For strict schema validation, use structured outputs with the native Claude API.